"Allow" and "Don't allow" are the two answers to a permission request from an artifact installed with Claude Desktop's beta Install as app feature, and they last for different lengths of time. An "Allow" covers a single version of the app, so Claude asks again after any update, even one made by the user's own edits. A "Don't allow" stays until the user changes it. One gap remains: code that the app loads from another site can change without a new request.